**Claude Models API: List Models and Get a Model**

The Models API is the part of Anthropic's Claude API that deals with the models themselves. It has two endpoints, and both use the HTTP GET method. List Models lists the available models. Get a Model gets one specific model, which the caller identifies with the `model_id` segment of the path.

```
GET /v1/models
GET /v1/models/{model_id}
```